**Stop only, or stop and send a spoken prompt**

To finish speaking and send the prompt to Claude with a single action, press Enter. To turn off listening without that combined send, click the microphone icon a second time. These are the two ways to end a dictation session in Claude for M365. Dictation itself is restricted to desktop Excel, PowerPoint, Word, and Outlook, and it requires an organization on direct Claude authentication instead of a third-party platform.